A newsletter publisher wants an agent to pull subscriber charts from a dashboard that has no export button. The quickest route seems to be copying the founder's browser profile, which is already logged in to the dashboard and also to the company's bank and email. The agent is built on the beta browser toolset in the Claude TypeScript SDK with `claude-opus-5-6`, and it has `javascript_exec` enabled so that Claude can run scripts in the page.

That profile is the wrong one to use. A script run through `javascript_exec` has the page's own authority: its cookies, its storage, and its signed-in sessions. The profile must therefore not be signed in to any account whose data or actions the publisher wouldn't hand to Claude. The developer should start from a fresh profile. The rule is identical for the Python SDK.